Omar writes a script that checks the storage identifiers coming out of Terraform, and it rejects one that looks like an S3 bucket ARN. The values come from the `anthropic_beta_workspaces` data source in the Anthropic Terraform provider (public beta), read with `efs-2026-10-01` in `betas`. Inside `inference_data_privacy`, the `external` block of both `safeguards_storage` and `transcripts_storage` has a read-only string, `external_storage_id`. It holds the External Storage ID, which starts with `estrg_`.

His script assumed that prefix always appears, but there is an exception. Through Claude Platform on AWS, storage whose `provider_config.type` is `aws` has its bucket ARN as its ID instead:

```
arn:<partition>:s3:::<bucket_name>
```

Here `<partition>` is the partition of the bucket's region. Omar updates the check to accept either form, for both storage attributes.